Suppose an MCP App (interactive UI rendered in Claude by an MCP server) displays a table, and Claude should be able to change which rows are selected or update a list on screen. The developer enables this by registering tools in the app's UI, a capability called app tools. Before building on it, the developer should check two requirements: the connector must be backed by a remote server, and the organization must have access, which not every organization does.